# A planning conversation about two Bedrock services

Priya and Tomás own two services that call Claude through Amazon Bedrock, and both are headed for Claude Platform on AWS, where Anthropic runs the stack.

**Tomás:** I assumed we would change a hostname and be done. We sign with SigV4 already.

**Priya:** SigV4 is still supported, but the signing context is different. The base URL, API format, model IDs, SDK client and package, streaming format, headers and region availability are on the change list too. How many of them affect us depends on where each service starts.

**Tomás:** The summarizer posts to `/anthropic/v1/messages` on `bedrock-mantle.{region}.api.aws`.

**Priya:** That is the smaller job. Its bodies are in Messages API format today. We point it at `aws-external-anthropic.{region}.api.aws`, which serves the Claude API under `/v1/{endpoint}`. Then we update the SigV4 service name and the model IDs and add the `anthropic-workspace-id` header.

**Tomás:** Does its streaming code survive?

**Priya:** The format is unchanged. `bedrock-mantle` streams server-sent events (SSE), and so does Claude Platform on AWS, matching the Claude API.

**Tomás:** The chat backend calls InvokeModel on `bedrock-runtime.{region}.amazonaws.com`.

**Priya:** Give that one more time. Anything on InvokeModel or Converse needs its request and response shapes rewritten to the Messages API format. It also streams with AWS EventStream, so the reader has to move to SSE.

**Tomás:** Our research group has an Anthropic organization. Can we convert it for this?

**Priya:** No, existing organizations can't be converted. Sign-up creates a new one. We never dealt with this on Bedrock because Bedrock doesn't require an Anthropic organization.